Two hundred problems, each configuration run 3 times between August 1 and 2, 2026, underlie one of Anthropic's effort measurements for Claude Fable 5 on Claude Platform. The tasks call for wide-ranging web research, and the score depends on how complete and how accurate a many-row table turns out. The benchmark is WideSearch, published by Wong et al. in 2025 as "WideSearch: Benchmarking Agentic Broad Info-Seeking."